**Q: I ran `claude -p` with `--output-format stream-json --verbose` and the first tool call in the output isn't mine. Did my MCP tool not run?**

Keep reading, because other tool calls can appear before yours. Claude Code's `stream-json` output is one JSON object per line. Search it for the `tool_use` block whose `name` is your tool in the form `mcp__<server>__<tool>`. Its `input` holds the arguments Claude chose, and the `tool_result` block after it holds the text your server returned. For `roll_dice` on a server registered as `quickstart`, with surrounding fields removed:

```text
{"type":"tool_use","name":"mcp__quickstart__roll_dice","input":{"count":3,"sides":20}, ...}
{"type":"tool_result","content":[{"type":"text","text":"Rolled 3d20: [9, 14, 5] total=28"}], ...}
```

Finding that pair confirms the tool ran.